Haiku 4.5 became the model for background requests behind a Claude apps gateway in Claude Code 2.1.295. It took the place of the session's model for those requests. The change includes a fallback: where the gateway does not serve Haiku 4.5, background requests use the session's model instead. Claude Code is Anthropic's agentic coding tool.